**Q: Are Files and Skills still beta-only in the Anthropic Java SDK? I've always reached them through `client.beta()`.**

They are no longer beta-only. Version 2.56.0 of the Anthropic Java SDK, released 2026-08-19, reflected the Files API and the Skills API becoming generally available (GA). The non-beta services are `client.files()` and `client.skills()`. That release also added the computer use and browser use toolsets.

The beta services stayed in the SDK. Version 2.59.0 (2026-08-27) changed `client.beta().files()` and `client.beta().skills()` to return the same shapes as the GA services, with `Beta`-prefixed model class names, so code that stays on the beta path is affected by that upgrade.